A long prompt, a long answer, or a different thinking effort will each change how quickly a Claude response arrives, so no label predicts the exact wait. What a label can do is order the models relative to today's lineup, and that ordering is called comparative latency. From slower to quicker it reads Moderate for Claude Fable 5.2 and Claude Opus 5.6, Fast for Claude Sonnet 5.6, and Fastest for Claude Haiku 5.5.